**Q: Model mapping in portfolio-rebalance-review: what's the output, and what happens to holdings the model lacks?**

Step 3 of this skill, from Anthropic's Claude for Financial Advisors plugin, outputs a mapping table laid out as current holding → model position → fit. The fit column takes one of three values: matched, close substitute or orphan. An orphan is a holding with no counterpart in the model portfolio, and its model-position cell reads "— none in model". The skill tells Claude never to fill that cell with a substitute it picked for the holding.